`@anthropic-ai/sdk/helpers/beta/toolsets` is the TypeScript SDK entry point for most of what a custom driver needs. A driver is the class that operates the browser for Claude's browser use tool, and the toolset class is in beta. This path exports `ToolError` plus the result, option, and context types. The action input types are found elsewhere, under `@anthropic-ai/sdk/resources/beta`.

```typescript
import {
  type BetaBrowserNavigateResult,
  type BetaBrowserToolsetOptions,
  type BetaScreenshotResult,
  type BetaToolsetCallContext,
  type BetaURLContext,
  ToolError
} from "@anthropic-ai/sdk/helpers/beta/toolsets";
import type {
  BetaBrowserLeftClickInput,
  BetaBrowserNavigateInput,
  BetaBrowserScreenshotInput
} from "@anthropic-ai/sdk/resources/beta";
```